**Does Anthropic train Claude on what we put into the Claude Team plan?**

Not by default, according to Anthropic. In its January 28, 2026 announcement of updates to the Claude Team plan, the company wrote: "Your data stays private—we don't train Claude on your content by default." The statement has two parts, that a Team customer's data stays private and that the customer's content is not used to train Claude. The second part carries the qualifier "by default," so it describes the plan's default behavior. Anthropic directed readers to its Help Center for more information about the Team plan.